**Q: To start a session I need agent and environment IDs, but all I ever wrote were resource files. How do I match a file to its ID?**

Open `claude-lock.json`. After `ant apply`, the `ant` CLI command for managing Claude Managed Agents resources as files, that is where you read agent and environment IDs. Each entry under `resources` takes its name from the file that it came from, so an agent defined in `./agents/summarizer.md` appears under the name `./agents/summarizer.md`. Every entry has an `id`. Find the entry for your agent's file and the entry for your environment's file, then pass their IDs to the session command:

```bash
ant beta:sessions create \
  --agent agent_011CYm1BLqPXpQRk5khsSXrs \
  --environment-id env_01595EKxaaTTGwwY3kyXdtbs \
  --title "Summarization task"
```